**Working out what each project costs**

A finance partner at an architecture firm wants Claude costs split by client job. Staff already keep one Claude Desktop project per job, yet he has been estimating the split from a survey of who worked on what.

The firm's telemetry can supply it. Claude Desktop v20.12914.0 (2026-12-31) added `claude.project.id` to the OpenTelemetry data of chats, tasks, and Code sessions in projects on the user's computer, for third-party (3P) deployments. Its purpose is to show each project's cost, so the firm's administrator can group the data by that field.

Readable names are less complete. Only some of the data also carries `claude.project.name`. Chats and tasks in `managedProjects` always have the name. For everything else, `claude.project.id` is the field to group by.